Kenji builds software for hotel lobby kiosks. His new app has to be authorized with Zoom, yet the kiosk has no web browser to show a login page.

The Zoom plugin's `zoom-oauth` skill, published as partner-built work in Anthropic's knowledge-work-plugins repository, assigns devices without browsers, such as TVs and kiosks, to the device authorization flow (Device Authorization Grant, RFC 8628). It uses a General app and this grant type:

```
urn:ietf:params:oauth:grant-type:device_code
```

The flow is implemented with polling, and `examples/device-flow.md` contains a complete polling implementation. The skill lists a 1-hour token expiry for this flow, renewed with a refresh token that has a 90 day expiry. Kenji's reading order is the device flow part of `concepts/oauth-flows.md`, the polling example, and then `troubleshooting/common-errors.md` for device-specific errors.